# Incident review: a PDF importer that hid its errors

**Background.** A Java service imports PDFs from the web into the Claude API with the Anthropic Java SDK. It follows the usual sequence: wrap the content in a `com.anthropic.core.MultipartField`, place it in `FileUploadParams`, and call `client.files().upload(params)` to get a `FileMetadata`. The last two types are in `com.anthropic.models.files`.

**What went wrong.** One `catch (Exception e)` block logged "import failed" for every problem. On-call staff couldn't tell a refusal from the API apart from a failure to connect.

**The change.**

```java
FileUploadParams params = FileUploadParams.builder()
    .file(
        MultipartField.<InputStream>builder()
            .value(URI.create("https://example.com/path/to/file").toURL().openStream())
            .filename("document.pdf")
            .contentType("application/pdf")
            .build()
    )
    .build();

try {
    FileMetadata fileMetadata = client.files().upload(params);
} catch (AnthropicServiceException e) {
    System.out.println("API error, retry-after=" + e.headers().values("retry-after"));
} catch (AnthropicException e) {
    System.out.println("Other failure: " + e);
}
```

The upload itself was already correct: it passes the URL's stream as the value, along with a filename and a content type.

**Why two handlers.** Each exception for an API error response extends `AnthropicServiceException`, so the first clause sees all of them. The second clause catches the remaining subclasses of `AnthropicException`, which is where a connection failure lands.

**What the log gained.** The first handler can call `headers()` to read the error response's headers. Since `values("retry-after")` yields a list of that header's values, the log line prints a list and not a single string.